The Trend panel of the morning-plant-pulse dashboard, in Anthropic's Claude for Manufacturing plugin, has set wording for runs without history. With no stored history and nothing to back-fill, it holds no empty chart and says "First run: no stored history yet. The trend starts with tomorrow's run." A fallback run cannot read stored records. If the exports cover earlier days, the panel may be built from them and labelled "from this run's exports, not stored history"; if not, it says the trend is unavailable because the dashboard could not be read.